# Design review: certificate plan for a Claude Enterprise MCP tunnel deployed with Kustomize

**Proposal under review.** Deploy the MCP tunnel stack for Claude Enterprise with Kustomize. Create our own certificate authority (CA), let the stack's setup component issue the proxy's server certificate, and keep the CA key in our certificate system.

**Comment 1: the option doesn't fit the deployment tool.** Kustomize is a supported way to do a new install, alongside Helm, Argo CD and `kubectl apply`, and Docker Compose on a Linux host. However, Kustomize and `kubectl apply` both require your own server certificate. The proposal describes the "your own CA" option, where the setup component issues that certificate, so it has to change.

**Comment 2: the key location contradicts the option.** Under "your own CA," the CA key is in the deployment, and the same holds for a setup token. Of the three options, only "your own server certificate" keeps the key out of the deployment.

**Comment 3: assign the work that the fix creates.** Switching to "your own server certificate" resolves both comments. We create the CA, an Owner or Primary Owner adds it in claude.ai, and the key remains in our own certificate system. In exchange, the setup component no longer issues or renews the server certificate. The plan should name the person who issues, checks and renews it.

**Comment 4: settle this before installing.** Changing the certificate option on a running install means a second install that replaces the first.

**Outcome.** Revise the proposal to "your own server certificate," with a named person responsible for renewal.